**The four startup steps of the Claude Managed Agents Compose stack**

The Compose stack for self-hosted Claude Managed Agents, a development setup, starts in four steps. First, extract the release archive and enter its `compose` directory, replacing `<archive>` with the archive's name minus `.tar.gz`. Second, create the `.env` file that holds the stack's secrets. Third, build and start the containers. Fourth, ask the server whether it is ready.

```bash
# 1
tar -xzf <archive>.tar.gz && cd <archive>/compose
# 2: create .env beside docker-compose.yml
# 3
docker compose up --build -d
# 4
curl -s http://127.0.0.1:8400/cma-server/readyz
```